A recipe chatbot runs in Python on Lambda, and its developer wants the Claude client to sign in with the function's AWS identity. Workload Identity Federation exchanges an STS token for Claude API access, and the Anthropic Python SDK configures it through `WorkloadIdentityCredentials`:

```python
import os

import anthropic
import boto3
from anthropic import WorkloadIdentityCredentials


def get_sts_web_identity_token() -> str:
    sts = boto3.client("sts", region_name="us-east-1")
    resp = sts.get_web_identity_token(
        Audience=["https://api.anthropic.com"],
        SigningAlgorithm="RS256",
        DurationSeconds=300,
    )
    return resp["WebIdentityToken"]


client = anthropic.Anthropic(
    credentials=WorkloadIdentityCredentials(
        identity_token_provider=get_sts_web_identity_token,
        federation_rule_id=os.environ["ANTHROPIC_FEDERATION_RULE_ID"],
        organization_id=os.environ["ANTHROPIC_ORGANIZATION_ID"],
        service_account_id=os.environ["ANTHROPIC_SERVICE_ACCOUNT_ID"],
        workspace_id=os.environ.get("ANTHROPIC_WORKSPACE_ID"),
    ),
)

message = client.messages.create(
    model="claude-opus-5-6",
    max_tokens=1024,
    messages=[{"role": "user", "content": "Suggest a soup with leeks"}],
)
```

The provider function itself is passed, without parentheses, so the SDK can call STS again on each refresh. The remaining arguments identify the federation rule, the organization, the Anthropic service account and the workspace. After that, the chatbot sends requests with `client.messages.create(...)`.